To adjust the depth of thinking on Claude Fable 5.2 or Claude Mythos 5.2, a developer chooses among five levels, every one of which these models support. Leaving the choice unmade yields `high`, the same default that Claude Fable 5.1 has. The Messages API control that offers these levels is the effort parameter, and it follows identical rules for `claude-fable-5-2` and `claude-mythos-5-2`.